`Model.CLAUDE_OPUS_5_6` is the constant passed to `.model(...)` in a minimal Anthropic Java SDK request. It is set on `MessageCreateParams.builder()` together with a token limit and a user message, and the built object goes to `client.messages().create(params)`, where `client` is an `AnthropicClient`:

```java
MessageCreateParams params = MessageCreateParams.builder()
    .maxTokens(1024L)
    .addUserMessage("Hello, Claude")
    .model(Model.CLAUDE_OPUS_5_6)
    .build();

Message message = client.messages().create(params);
```

The `L` in `1024L` marks a long value. `Model`, `MessageCreateParams` and the returned `Message` are all imported from `com.anthropic.models.messages`.